**Lindy Autopilot vs. Agent Builder: what's the difference?**

Both are features that Lindy, the AI-powered automation platform, launched with Claude powering them. Autopilot is a native computer use capability. Agent Builder creates agents from simple prompts. Anthropic's case study on Lindy introduced them as two new features and said that these tools let customers create highly capable agents quickly and easily. The short way to tell them apart is that Autopilot concerns computer use, while Agent Builder concerns turning a prompt into an agent.